Hana tests desktop software on two Macs and has Claude operate apps on screen for her. After an update, the older Mac, which runs macOS 13, no longer supports this. On the newer one, Claude declines to touch one particular app.

The feature is computer use, and Claude Code 2.1.339 changed it on macOS in two ways. It now requires macOS 14 or later, which explains the older machine. Hana needs macOS 14 or a newer version there to use the feature.

Computer use also now refuses apps that are on the Claude desktop app's denied apps list. For the newer Mac, that list is the thing to check: if the app appears on it, the refusal is the behavior that 2.1.339 introduced.